A marketing planner works at a retailer that already pays for Microsoft's own AI assistant. He has heard good things about Anthropic's models and asks whether he can use them for his budget spreadsheet and campaign slides as part of what the company has.

Anthropic's announcement of Claude for Microsoft 365 addresses people in his position. Microsoft 365 Copilot customers can also work with Claude AI models directly within Excel and PowerPoint. The statement names those two apps only, which happen to be where the planner's spreadsheet and slides live. Anthropic presents this as an option alongside the four Claude add-ins for Excel, PowerPoint, Word and Outlook, which organizations reach with a Claude account or through an existing LLM gateway.